**Background tasks when a Claude Code self-hosted runner retires**

A turn can end while its background tasks continue. If the runner has reached its `--retire-at` time, those tasks get at most 60 seconds, after which the session is released whether or not they've completed. When they do complete but the follow-up turn that reads their results hasn't yet run, the session stays on the runner until that turn ends. The wait for the turn to begin is bounded by `SELF_HOSTED_RUNNER_BG_RESULT_GRACE_MS`. Team and Enterprise organizations have Claude Code self-hosted environments in public beta.